To find out when Anthropic assumed one of the IAM roles for your Amazon S3 bucket, you can look back 90 days without configuring anything. This applies to customer-owned storage under Enterprise Frontier Safeguards, a beta offering. Every role assumption by Anthropic leaves a record in your AWS account, and those records appear in the `us-east-2` region. The view that lists them is AWS CloudTrail Event history. Because it shows a single region at once, make sure `us-east-2` is the region you have open.